**`otlp_endpoint` and `otlp_headers` in direct provider deployments**

`otlp_endpoint` and `otlp_headers` define the custom OpenTelemetry collector for Office agents in direct provider deployments on Microsoft Office (Amazon Bedrock, Google Vertex AI, or a gateway). `otlp_endpoint` is an HTTPS URL, the base address of the OTLP collector; the add-in strips any trailing slash and appends `/v1/traces`. `otlp_headers` is optional and carries authentication headers as `key1=value1,key2=value2`, the same format as the `OTEL_EXPORTER_OTLP_HEADERS` environment variable. An unset or empty `otlp_endpoint` means no custom collector is configured, and the add-in falls back to default behavior.